**Worked example: studying a course in the Claude desktop app**

Priya uses a recent version of the Claude desktop app with the Claude Academy connector enabled, which lets Claude search and read Anthropic's learning site.

**Finding a course.** She asks, "Search Claude Academy for courses about building MCP servers and give me the links." This is work for the `search_academy` tool, a keyword search over courses, lessons, tutorials, and use cases. She gets ranked results with links and a note of which pages include video. Searches can be filtered by kind (course, lesson, tutorial, use case) and by product, including Claude, Claude Cowork, Claude Code, and the Claude Platform. All results are English-language, because Academy's translated pages aren't searched.

**Opening it.** She says, "Show me that course." Asking for the item itself usually brings up an interactive card through `show_content`, possibly after a permission request.

**Picking a lesson.** Choosing a lesson on the course's card usually opens it there, and the card tells Claude which lesson is open. Sometimes the click instead writes a message from her asking Claude to teach it.

**Doing an exercise.** Most exercises run in the card in a recent version of the desktop app or of Chrome on a computer. Where one can't run, the card links to it on the site. The card calls the connector itself for the images or exercise code it needs. What Priya types isn't saved or sent to the connector or to Claude, and it clears when she changes lessons or closes the card.

**Leaving the card.** Videos, quizzes, quick checks, and members-only lessons happen outside the card.